**Design documents in Claude Cowork: the parts involved**

A design doc, also called an RFC, is a written engineering proposal that reviewers read before a decision is made. Claude Academy lists "Write the design doc or RFC" as an engineering use case for Claude Cowork. It takes about 10 minutes and ends with a structured proposal in which the prior art (what has been tried before) and the trade-offs are already filled in.

Two kinds of setup support the workflow: a plugin and connectors.

The plugin is called Engineering. It streamlines standups, code review, architecture decisions, incident response and technical documentation, and it can run with a team's existing tools or standalone. Two of its skills concern design work:

- `/system-design` designs systems, services and architectures. It arrives already structured to fill an RFC template and to look up prior art across a wiki, which makes it the starting point for a design doc.
- `/architecture` creates an architecture decision record (ADR) or evaluates one.

The plugin is not a requirement. Where an admin manages plugins and Engineering is not available yet, the user skips that step and asks Claude Cowork for the design doc in a plain prompt, which works without the skill.

Connectors let Claude work directly with a team's systems. Each tool that Claude should use needs a connector of its own, so a team that wants Claude to consult both its wiki and its code adds one for each. Permissions and access remain under the user's control.